A team that cares about latency, and is free to place its encryption key for Claude Platform or Claude Enterprise wherever it likes, has one region to prefer. Placement there is a recommendation and not a requirement, since customer-managed encryption keys (CMEK) with AWS KMS work with a key created in any AWS commercial region. The region with the lowest latency is `us-east-2`.